**Do I register a callback to handle partial output?**

*So I'm writing a little terminal chat toy in .NET, and I'd love to handle Claude's response piece by piece. I went hunting for an event to subscribe to and came up empty. How's it done in the Anthropic C# SDK?*

You iterate. `client.Messages.CreateStreaming(parameters)` accepts a `MessageCreateParams` and returns an `IAsyncEnumerable` of response chunks, each of which can be processed the moment it arrives:

```csharp
AnthropicClient client = new();

MessageCreateParams parameters = new()
{
    MaxTokens = 1024,
    Messages = [new UserMessageParam { Content = "Hello, Claude" }],
    Model = Model.ClaudeOpus5_6,
};

await foreach (var message in client.Messages.CreateStreaming(parameters))
{
    Console.WriteLine(message);
}
```

The loop body is where your per-chunk handling goes, with no wait for the full response. Include `using System;`, `using Anthropic;` and `using Anthropic.Models.Messages;`.